**Checking an async tool loop before production**

Does your Claude application stream partial output from slow tools, accept follow-up messages, or need to survive a long API outage? Does it use server tools, the MCP connector or programmatic tool calling, or set `thinking` or `fallbacks`? Each of these calls for code of your own if you started from the reference Python async tool loop for the Messages API. That program handles slow tool calls whose results arrive late, and it omits all five areas on purpose so that it remains brief.